While reviewing a film composer's contract, attorney Samuel needs to know whether a moral rights waiver is enforceable in a particular country. The legal research tool his team configured returns almost nothing. He worries that an assistant might quietly patch the hole from memory.

The "No silent supplement" rule in the `/ip-clause-review` skill of Anthropic's claude-for-legal repository (ip-legal plugin) forbids that. When the configured tool returns few or no results for a rule the memo needs, Claude is told to report what was found and stop. It must not fill the gap from web search or model knowledge without asking.

Claude instead offers four options: broaden the search query, try a different research tool, search the web with results tagged `[web search — verify]`, or flag as unverified and stop. The purpose is that a lawyer like Samuel decides whether to accept lower-confidence sources.